**List External Keys and Get External Key**

List External Keys and Get External Key are the two `GET` operations in the External Keys group of the Claude API's beta organization endpoints. List External Keys returns the external key configs in the caller's organization. Get External Key retrieves a single config in that organization, identified by the ID placed in the path as `external_key_id`.

```
GET /v1/organizations/external_keys
GET /v1/organizations/external_keys/{external_key_id}
```